**I'm new to all this and don't code. My understanding is that with IFTTT connected I can just type what I want to Claude in everyday words, even for smart home stuff. Have I got that right?**

You have. The IFTTT listing in the Claude marketplace says you can use simple natural language, directly from the chat. Controlling smart home devices is one of three uses it names. The other two are handling repetitive tasks and syncing data between productivity apps. The listing presents all three as ways for Claude to save you time.